Running a tool on a Model Context Protocol (MCP) server from Rust takes three steps with the rmcp crate: state the tool's name, attach arguments if the input is a JSON object, and send the request over the active session. An input that is not an object is sent without arguments. The request is built as a `CallToolRequestParams` value and submitted with `session.call_tool(params).await`.

```rust
let mut params = CallToolRequestParams::new(name.to_string());
if let Some(arguments) = input.as_object().cloned() {
    params = params.with_arguments(arguments);
}
```